**What is the `thinking-display-updates-2026-08-18` header for?**

*Spotted it in a colleague's Claude Opus 5.6 branch. Needed, or can I delete it?*

Keep it if the branch sets the `display` field of `thinking` to `"updates"`. That value is in beta and requires this beta header:

```python
thinking = {
    "type": "adaptive",
    "display": "updates",
}
```

On Claude Opus 5.6, a progress update is text between tool calls that's longer than a sentence or two. By default those updates are hidden, since `thinking` blocks arrive empty. With `"updates"`, the API returns a summary of each one, while the model's reasoning stays hidden. That fits a status feed for an agent where you want activity shown and reasoning left out. If you want reasoning summaries as well, the value to use is `"summarized"`.